**Claude Code started, but the channel didn't register**

When Claude Code launches without trouble and the channel you passed to `--channels` never registers, read the startup notice, which gives the reason. One cause is that the plugin isn't approved. While channels are in research preview, only approved plugins can push events into a session through that flag. By default, approval means being on Anthropic's list, which holds the channel plugins in claude-plugins-official. If an admin set `allowedChannelPlugins`, the organization's list applies in its place. Whichever list is in force is the effective allowlist.